**Generated parsers that a test suite can grade**

A shipping-data company has the Claude API write a parser for each new carrier file format, always at a high thinking setting. Every parser already runs against sample files that show whether it works.

Those tests are a usable failure signal, which is the requirement for re-running failures at higher effort. The pipeline sends every job with a low `output_config.effort`, runs the tests, and resubmits only the failing jobs at a higher level. Tests, a checker or a validator all qualify as the signal.

In Anthropic's coding runs, this cost a little over half as much as running everything at the higher setting, counting the failed cheap attempts, and held or slightly beat that pass rate. The reason to adopt it is the saving, not the lift. The estimate should include the checker's cost and the doubled wall-clock time on failures.